The Supplemental Anthropic Interviewer Privacy Policy, which applies to participants in Anthropic research studies, surveys, or interviews, points to the main Anthropic Privacy Policy for four topics. These are participants' rights and how to exercise them, how long personal data is retained, international data transfers, and how to contact Anthropic, including its Data Protection Officer. A participant can exercise their rights by emailing a request to Anthropic.